**We're on Claude Haiku 4.5 and Claude Opus 4.5. Do they think between tool calls by default?**

They don't. Thinking between tool calls is called interleaved thinking, and Claude Opus 4.5 and Claude Haiku 4.5 get it in only one way: with extended thinking plus a beta. Extended thinking is deprecated, and interleaving on top of it needs the beta. The header for these two models in the Messages API is `interleaved-thinking-2025-05-14`.

Both pieces are required, so extended thinking without the header won't interleave on either model. Models such as Claude Opus 5.6 and Claude Haiku 5.5 take a different route: in the Messages API, interleaved thinking is on by default for them as part of adaptive thinking, with available status instead of beta.